A company that runs capture-the-flag training exercises adds `claude-mythos-5-2` to its model picker, expecting that an ordinary Claude API account is all it takes.

An account alone isn't sufficient. Claude Mythos 5.2 is restricted to organizations that have been verified through one of Anthropic's verification programs, of which the Cyber Verification Program is an example. There are two ways to ask for access: submit an application to the program that matches your use case, or get in touch with your account team. In the meantime, the developer can build against Claude Fable 5.2 (`claude-fable-5-2`), which all Claude API customers can use. Claude Mythos 5.2 has the same capabilities as Claude Fable 5.2, and the two share prices, a 1M token context window, and 128k max output tokens.